Every slide that leaves a certain engineering firm has to match the company's look, and a proposal coordinator there is tired of restyling generic decks by hand. He wants new slides to follow the firm's own layouts from the start.

The Plus AI MCP plugin, listed on the Claude marketplace, lets him work from his own materials inside Claude. He can upload custom PowerPoint templates and design references, and he can use example slides. He can also apply updates to presentations using his templates, so the template serves for revisions as well as for new decks. One of the listing's sample requests shows the phrasing: “Use my PowerPoint template to create a presentation on the history of ChatGPT.” He first connects his Plus AI account; creation and editing require eligible account access and use Plus AI credits.